**`hmac.compare_digest` in Inference hooks verification**

`hmac.compare_digest` performs the final constant-time comparison when a Python AI security server checks an Inference hooks signature (Claude Enterprise only). It must receive bytes, because on `str` it raises for non-ASCII input. Everything else comes from the standard library too, though the Standard Webhooks project publishes verification libraries for most languages. Below, `key` is the decoded secret, `body` the raw bytes, and `message_id`, `timestamp` and `signatures` hold `webhook-id`, `webhook-timestamp` and `webhook-signature`.

```python
payload = f"{message_id}.{timestamp}.".encode() + body
expected = b"v1," + base64.b64encode(
    hmac.new(key, payload, hashlib.sha256).digest()
)
return any(
    hmac.compare_digest(expected, candidate.encode())
    for candidate in signatures.split()
)
```